Startup fails, and the error points to a spot in the YAML settings file. On a self-hosted Claude Managed Agents server, that is how an unrecognized key is reported, because the server won't run with a key it doesn't know. When the setting does appear in the documentation for self-hosted deployments, the remedy is a server upgrade. Annotations for the keys in common use ship with the archive itself, in a top-level file called `cma-server.example.yaml`.